**How to give a sandboxed agent a customer's access token through a profile**

With Linked billing (Claude Platform OAuth, in beta), an agent can call Claude with an OAuth access token that bills one linked customer. The Anthropic SDK, Claude Code, and the Claude Agent SDK can all read that token from a credentials file that belongs to a configuration profile. Setup takes four steps.

1. Create a configuration directory in the sandbox and add `configs/customer.json`:

```json
{
  "version": "1.0",
  "authentication": {
    "type": "user_oauth"
  }
}
```

Omit `client_id`. A profile that has one makes the SDK look for a refresh token in the file and do the refreshing itself.

2. Before the agent starts, write `credentials/customer.json` in that directory, so that `credentials` is a sibling of `configs`. The `expires_at` field is the token's expiry in Unix seconds.

```json
{
  "type": "oauth_token",
  "access_token": "sk-ant-oat01-...",
  "expires_at": 1793635200
}
```

Rewrite this file right after every refresh. The SDK picks up the new token with no restart.

3. Set `ANTHROPIC_CONFIG_DIR` to the configuration directory, and set `ANTHROPIC_PROFILE` to `customer`.

4. Unset all other credentials, since any of them can win over the profile. The list includes the environment variables `ANTHROPIC_API_KEY` and `ANTHROPIC_AUTH_TOKEN`. For Claude Code it also includes the `CLAUDE_CODE_OAUTH_TOKEN` environment variable and the `apiKeyHelper` setting.